# How to compute descriptors the way the Binder Gauntlet back-tests did

Binder Gauntlet (`anthropics/life-sciences`) designs and checks de novo miniprotein binders. Its back-tests give developability descriptor ranges for 24 public reference proteins. These steps follow the same conventions, so that a design can be set beside those ranges.

1. **Start with the sequence.** The back-tests used Biopython on each sequence. The `binder-gauntlet` skill's `scripts/sequence_profile.py` reproduces every sequence column.
2. **Gather what the structure columns need.** They require a solvent-accessibility library and a model of the complex.
3. **Match the accessibility settings.** Use Shrake–Rupley accessibility with a 1.4 Å probe, counting protein heavy atoms only.
4. **Mark exposed residues.** A residue is exposed when its relative accessibility is ≥ 0.20 in the binder alone.
5. **Mark interface residues.** These lose at least 1 Å² of accessible surface when the partner is present.
6. **Compute surface regions.** For each exposed residue of a class, add up the accessible surface of all exposed residues of that class whose Cβ lies within 10 Å of it, then take the maximum over residues. The result is a residue-level analogue of the spatial-aggregation-propensity neighbourhood sum and is not a clustered patch.
7. **Label the origin of every structure value.** Reference values come from experimental structures, which lack disordered loops and termini (a median 6% of each sequence is unresolved) and therefore read slightly more hydrophobic than complete models. A design's values come from a predicted complex. Any table that holds both kinds should say which is which.